**`analyze_scatac`**

`analyze_scatac` is the complete scATAC-seq pipeline function in the PeakVI reference of the scvi-tools skill, part of Anthropic's bio-research plugin. PeakVI is a deep generative model for scATAC-seq data. The function takes a raw peak-cell matrix as an AnnData and returns a tuple of the processed AnnData and the trained PeakVI model. Its other parameters set the optional batch annotation column, the number of top peaks, the latent dimensions and the Leiden clustering resolution.

```python
def analyze_scatac(
    adata,
    batch_key=None,
    n_top_peaks=50000,
    n_latent=20,
    resolution=0.5
):
```